A trailing `*` in `subject_prefix` changes how a Claude Workload Identity Federation rule matches: without it, the value must match exactly. For a GitHub Actions rule with the `org:admin` scope, compare these values:

```
repo:my-org/my-repo:ref:refs/heads/main
repo:my-org/my-repo:*
```

The first pins the rule to one branch, which should be a protected one. The second also accepts `pull_request` runs, fork-triggered runs included, letting anyone who can open a pull request against the repository mint an `org:admin` token.